**I assumed Claude in Excel only looks at the tab I have open and guesses the rest. Is that right?**

That isn't how it works. When you ask Claude in Excel about a workbook model, it reads every sheet before it answers. In the Claude Academy tutorial on validating an ASC 606 revenue recognition model, the workbook has six sheets, and Claude reads all six before explaining how they connect.

Reading everything first does two things. It prevents errors that come from incomplete context, because the explanation rests on the whole workbook instead of a guess. It also gives Claude a baseline for your follow-up questions, so later requests in the conversation build on what it has already read.